**Q: We still have unused usage credits on our Claude Team plan. Should we burn through them before switching to usage-based Enterprise so they aren't lost?**

There's no need to spend them early. If you bought usage credits for your Claude Team plan, whatever balance remains unused rolls over in the migration and becomes available on your new usage-based Enterprise plan. As for how charges work from then on, usage-based Enterprise plans bill usage according to what your organization actually consumes. For a fuller explanation of Enterprise billing, see the Help Center article "How am I billed for my Enterprise plan?"